An alerting script at an insurance broker emails the IT lead whenever Claude chat usage falls sharply week over week. It fired on Monday, yet total cost and the overall number of active users look the same as before.

This pattern matches staff beginning to use Chat and Cowork unified, which brings Cowork's features into claude.ai chat. Once a user starts with it, the Claude Enterprise Analytics API moves that person's usage out of the chat and Cowork figures and into the Chat and Cowork unified figures. Days before the start are left as they were, under chat or Cowork, so a chat-only trend line can step down at that point.

Organization-wide figures are unaffected, including total token usage, total cost, and overall active user counts. The developer should base the alert on one of those, which do not move when usage changes product category.